**Is a design system still capped at 1,024 files?**

*Last time I checked, Claude Desktop on 3P stopped at 1,024 files for a brand folder. Our icon set alone is bigger than that.*

That cap applies only to versions before Claude Desktop 20.10192.0. From 20.10192.0 on, a design system (the folder of brand files that Claude follows for designs and slides) added from a folder can hold up to 4,080 files. The size limit is 256 MB.

Two other conditions can catch you. Any single file larger than 20 MB is skipped, so check your biggest pictures before you add the folder. And where the `allowedWorkspaceFolders` setting is in use, the design system folder has to sit inside one of the folders that it allows.